Some support teams have only a few dozen tickets labeled with their correct category. That amount falls far short for traditional machine learning, which depends on massive labeled datasets. A pre-trained large language model can work effectively from a set that small, so data preparation takes much less time and money. When labeled training data is scarce, the better fit for ticket classification is Claude.